A terminal app that follows a Claude Managed Agents session can show what the agent says and which tool it is using. The text arrives as blocks in `Content` on `anthropic.BetaManagedAgentsAgentMessageEvent`, each with a `Text` field. The tool's name is `Name` on `anthropic.BetaManagedAgentsAgentToolUseEvent`. Both are beta types of the Anthropic Go SDK, reached by calling `AsAny()` on the streamed event.

```go
func show(e anthropic.BetaManagedAgentsStreamSessionEventsUnion) {
    switch event := e.AsAny().(type) {
    case anthropic.BetaManagedAgentsAgentToolUseEvent:
        fmt.Println("tool:", event.Name)
    case anthropic.BetaManagedAgentsAgentMessageEvent:
        for _, block := range event.Content {
            fmt.Print(block.Text)
        }
    }
}
```